**Do I still use `Message` and `StopReason` once I move to beta calls?**

*So my response-handling method takes a `Message` and checks a `StopReason`, and it's worked nicely. Now I'm adding a beta feature and hoping to reuse it unchanged. Will the types line up?*

They won't. The Claude API Java SDK has a separate pair of types for each client path. With `client.messages()`, the response type is `Message` and the stop-reason type is `StopReason`, both in `com.anthropic.models.messages`. With `client.beta().messages()`, the counterparts are `BetaMessage` and `BetaStopReason`, both in `com.anthropic.models.beta.messages`. Write the handler for your beta call against the second pair.

```java
// Non-beta
import com.anthropic.models.messages.Message;
import com.anthropic.models.messages.StopReason;

// Beta
import com.anthropic.models.beta.messages.BetaMessage;
import com.anthropic.models.beta.messages.BetaStopReason;
```